# Worked example: backgrounding a named Claude Code conversation

Priya runs Claude Code v2.1.246 and has a foreground conversation named `my-session`. She wants it to continue in the background, managed from agent view, the research-preview screen that lists background sessions.

She first runs `/status` and reads the `Session kind` row, which v2.1.221 added. It says `interactive`, the value for any session that isn't a background one.

On an empty prompt she presses `←`, then starts typing a follow-up while Claude Code is still waiting to background the session. The switch stops with this message:

```text
Backgrounding cancelled — you have unsent text in the input. Send it or clear it, then press ← again.
```

Version 2.1.219 added that cancellation so that a typed draft isn't lost. She clears the text and tries again. Agent view opens with `Your conversation moved to the background` above the list, a notice introduced in v2.1.218. That release also made `Esc` at the root of agent view return to the conversation she left, with double `Ctrl+C` remaining the exit. Had the conversation been impossible to reopen, Claude Code would have exited and printed a `claude --resume` command for it.

From another shell she runs `claude agents --json` and finds `my-session` once. Before v2.1.246, her original terminal could have appeared there as a second entry with that name.

When she attaches to the row, `/status` reports `background job · attached`. A background session with no terminal attached has the kind `background job · unattended`.

If she backgrounds the named conversation again later, the new row can be called `my-session (2)`, and the first row keeps its name. Releases before v2.1.246 added a row with an identical name.